The performance-report skill in Anthropic's knowledge-work-plugins marketing plugin benchmarks email unsubscribe rate, which is unsubscribes / emails delivered, at under 0.5%. Email conversion rate, conversions / emails delivered, has a range of 1-5%. List growth rate is (new subscribers - unsubscribes) / total list, with a benchmark of 2-5% monthly. Revenue per email is total revenue / emails sent, and for this metric the skill gives no range, stating that it varies.